A developer designing the back office for a tabletop game publisher sketches the buttons that staff need for the rules-explainer agent: change it, see what changed, and retire it when an edition goes out of print.

Claude Managed Agents (beta) has a lifecycle operation for each, where an agent is a reusable, versioned configuration:

- **Update** produces a new agent version when the configuration changes. In Python it is `client.beta.agents.update`.
- **List versions** returns the full version history, through `client.beta.agents.versions.list`.
- **Archive** makes the agent read-only, through `client.beta.agents.archive`. New sessions cannot reference it, while existing sessions continue to run.

The Edit button may leave the version number unchanged, because an update that alters nothing creates no new version. The Retire button deserves a confirmation prompt, since archiving cannot be undone and the API rejects updates to archived agents.